# How to verify a new Cloud Storage bucket for Enterprise Frontier Safeguards

Enterprise Frontier Safeguards (EFS), which is in beta, can keep a workspace's Sealed Safety Data in a bucket in your own cloud account. This arrangement is called customer-owned storage. After you put a workspace on a Google Cloud Storage bucket, work through these steps before the workspace carries traffic that you need stored there.

1. **Send test requests.** Put no sensitive data in them. On Claude Platform, use a credential for that workspace, and if the Messages API answers with a 503 error coded `storage_not_ready`, try again in a minute.
2. **List the `slab/` folder.** Take `bucket_name` and `organization_id` from the apply command that you ran during setup:

   ```bash
   gcloud storage ls gs://acme-claude-retention/8a3f2c1e-5b7d-4e9a-a1c6-2f4e8d0b7c35/safeguards-data/slab/
   ```

   If the command still stops with "One or more URLs matched no objects.", contact your Anthropic account team.
3. **Wait 10 more minutes once objects appear.** Anthropic's servers pick up the change at different times, so Sealed Safety Data might go to Anthropic-managed storage until then. Keep sending test requests only.
4. **Check who reviews Safety Cases.** Turning off Anthropic Human Review can take up to 2 hours. Open the Workspaces page in the Claude Console and look at the workspace's side panel, where **Case review by** should read **My organization**. If it reads anything else, contact your account team before you send real traffic.

With EFS, your own team reviews Safety Cases. Their files go in the bucket folder named after your Anthropic organization ID, at paths such as `<organization ID>/review-cases/<id>.json` and `<organization ID>/review-responses/<case_id>.json`.